**`uv run weather.py`**

`uv run weather.py` is the command that starts the Python weather server from the Model Context Protocol (MCP) tutorial. After launch, the server listens for messages from MCP hosts, the applications that connect to servers, such as Claude for Desktop. The server exposes two tools, `get_alerts` and `get_forecast`, and requires Python 3.11 or higher along with the Python MCP SDK 2.4.0 or higher.

```bash
uv run weather.py
```